Every Monday a nonprofit's communications director reports on the donation ads. She wants to say whether results moved since the last period, what is going wrong, and what to do next. She also wants to be sure that pulling the report alters nothing in the accounts.

The Adspirer Search Ads plugin for Claude has a command for this:

```
/performance-review
```

It produces a scorecard for her Google Ads and Microsoft Advertising campaigns, compared with the previous period. The scorecard includes the top problems and the next actions. It is read-only, so running it does not change the campaigns. If the director later wants fixes proposed for spend that is not converting, the plugin offers a separate command, `/wasted-spend`, whose fixes are applied only after she approves.